A principal looking at a possible acquisition wants a fast read on the numbers. How do returns change if the firm pays a higher price, borrows more, sells at a lower multiple, sees slower growth, or holds the company longer?

The `returns-analysis` skill, part of the Valuation Reviewer plugin in the Claude marketplace, answers questions of this shape. It builds quick IRR/MOIC sensitivity tables for private equity (PE) deal evaluation. IRR is the internal rate of return, and MOIC is the multiple on invested capital. The skill models returns across five kinds of scenarios: entry multiple, leverage, exit multiple, growth, and hold period. Each of her questions corresponds to one of them. The plugin's listing names "sizing up a deal" as a time to use the skill, which is the stage she is at.